**I delete stored container IDs from my database as soon as `expires_at` passes. Sound design?**

You are probably discarding containers that still work. When Claude runs code with the code execution tool on the Claude API, the response carries a `container` object holding `id` and `expires_at`. That timestamp is a rolling value with a shorter horizon, and it doesn't report the container's real cutoff, which falls 30 days after creation.

An idle container is checkpointed after about 5 minutes and is restored when a request supplies its ID inside the 30-day window. For cleanup, note when you first received each ID and count 30 days from the container's creation. If a request does fail because the container expired, resend it without the `container` parameter to get a new one.